`max_tokens` in the Claude API caps the length of a single response, and the model cannot see the cap. Lowering it therefore does not make the model economize. Turns that needed more room are discarded, and they are still billed. The better way to save money is the effort parameter, which governs how much thinking, tool calling and self-verification the model does and which, unlike the cap, is visible to the model.